`anthropic.BetaAgentArchiveParams{}` is the third argument of `client.Beta.Agents.Archive`, the Anthropic Go SDK call that archives an agent in Claude Managed Agents (beta). The struct is passed empty, following the context and the agent ID. Two values come back, a result and an error, and the example below ignores the result.

```go
_, err = client.Beta.Agents.Archive(ctx, agent.ID, anthropic.BetaAgentArchiveParams{})
if err != nil {
    panic(err)
}
```